`/ship didn't commit your uncommitted work` is a Claude Code message that means that `/ship`, the pull request command, left newer work off a pull request that's already open. Causes include a public repository, auto-merge turned on, and a merge or cherry-pick in progress. If the message gives a `git push` line, commit the work yourself, then run that line. Otherwise, run `/ship` again when the message says to.